One-turn reminders and mid-conversation effort changes both travel as `role: "system"` entries in Claude API `messages`, so their betas are easy to confuse. The field in use identifies the right one.

| Goal | Field | Beta |
|---|---|---|
| Reminder that renders for one turn | `clear_at: "next_user_message"` | `mid-conversation-system-clear-at-2026-08-21` |
| New effort for later turns | `output_config: {effort: ...}` with `content: []` | `mid-conversation-output-config-2026-07-01` |

Wherever mid-conversation system messages are supported, by model and platform, the reminder beta is too. The effort beta is listed for a narrower set of models and also depends on platform.